Students who want lasting skills rather than shortcuts or prompt tricks can build them through the 4D Framework (Delegation, Description, Discernment, and Diligence). The aim is collaboration with AI that is effective, efficient, ethical, and safe, whether the context is learning or a career. Claude Academy teaches this approach in its course AI Fluency for students.